A bookkeeping startup runs an invoice-reconciliation agent on Claude Managed Agents. The agent's own model, the executor, does the work, and a second model is configured as its advisor. A developer upgrading the agent changes the main model name to `claude-fable-5-2` and prepares to ship.

One more name needs editing. The advisor has its own `model` setting, and a Claude Fable 5.2 executor accepts only Claude Fable 5.2 or Claude Mythos 5.2 as its advisor. An advisor left on an older model, such as Claude Fable 5.1, doesn't meet that requirement. In the same change, the developer sets the advisor's `model` to `claude-fable-5-2` or `claude-mythos-5-2`.

Since Claude Mythos 5.2 is open only to organizations verified through Anthropic's verification programs, a startup without that verification picks `claude-fable-5-2`. Agents with no advisor skip this step.